**Claude Opus 5.6 as the sole other reader of Claude Sonnet 5.6 reasoning**

Claude Opus 5.6 is the one other model to which Claude Sonnet 5.6's reasoning transfers. Move a conversation from Claude Sonnet 5.6 to any other model, such as Claude Sonnet 5 or Claude Haiku 5.5, and the API drops the thinking blocks (the history entries that hold the reasoning) because that model can't read them. The loss isn't permanent for Claude Sonnet 5.6: should the conversation come back with its full history, the model reads the blocks it wrote earlier.